**When my Claude agent uses a tool, it always runs on my side, correct?**

*That's how it worked in the Messages API project I shipped, so I figured it was universal.*

It's true for that project, but tool execution, the step where an agent's tools actually run, differs across Claude's three build paths. On the Messages API, you run your own tools, along with your own infrastructure and an agent loop you wrote. With the Claude Agent SDK, tool execution is provided for you, though it still happens in a process you operate. With Claude Managed Agents, Anthropic hosts tool execution, together with the agent loop and the runtime. If your next project should have tool execution hosted by Anthropic, Managed Agents is the path that does that.